**Refreshing one stale page of an MCP list**

When a single cached page of a paginated list goes stale, a Model Context Protocol (MCP) client does not normally need to start the whole list again. The recommended behavior in the 2026-07-28 specification is to re-fetch just the page that expired. The client does so by sending the list request with that page's `cursor`, the parameter that selects a page. Pages refreshed at different times carry no consistency guarantee, so a client that needs a consistent snapshot SHOULD instead re-fetch from the start with no cursor.